Arjun, a freelance architect in Pune, pays for Claude Pro. His sister in Chicago uses Claude through her employer's Enterprise plan. Both heard about a version of Claude that handles errands across email and calendar, and they want to know who can try it.

The product is Claude Duet, a research preview with three requirements. You need a Pro, Max, or Ultra plan. Your Claude account must be in the US, India, Indonesia, Brazil, or Japan. You also need an invitation, which comes either from the waitlist or from someone who already uses Claude Duet.

Arjun meets the plan and country conditions, so he only lacks the invitation. His sister's work account doesn't qualify, because Claude Duet isn't available on Enterprise plans yet. Anthropic plans to bring it to those plans later.